**When a gateway must preserve both headers and a body field**

One of the gateway formats Claude Code supports needs pass-through in two places at once. The `anthropic-beta` and `anthropic-version` headers have to arrive upstream untouched, and so does the `anthropic_version` field in the request body. Its traffic uses the method suffixes `:rawPredict` and `:streamRawPredict`, with `count-tokens:rawPredict` left optional. This is the rawPredict format of Google Cloud's Agent Platform. Because that endpoint was formerly Vertex AI, the settings that turn it on keep the older name: `CLAUDE_CODE_USE_VERTEX=1` and `ANTHROPIC_VERTEX_BASE_URL`.